**Where connector calls originate in Claude Desktop on Claude for Government**

Connectors in Claude Desktop on Claude for Government are called from the desktop application itself. They do not run inside the sandbox, the local virtual machine where Claude executes shell commands and model-written code in Chat and Cowork. Both the built-in Microsoft 365 connector and the connectors an administrator adds reach their endpoints directly from the user's device. If a system proxy is configured on that device, those calls travel through it.